**Q: We route AWS traffic through our own gateway, and I wanted Claude Tag's to go through it too. The keys are definitely right, yet AWS returns `SignatureDoesNotMatch`. Could the gateway be the problem?**

Yes. With an **AWS SigV4** connector in Claude Tag, Agent Proxy attaches a signature to each outbound request using your stored credential. A second proxy or gateway between Anthropic and AWS invalidates that signature if it adds headers, strips them, reorders them, or re-signs the request. AWS then receives something different from what was signed and responds with `SignatureDoesNotMatch`.

Take your gateway out of the path by pointing the connector's **Allowed websites** field directly at the AWS endpoint, for example `s3.us-east-1.amazonaws.com`.